A regional sales manager has a quarterly review coming up. His leadership won't be satisfied with a count of what the team did. They want to see how that work connects to the deals now in progress.

Reporting of this kind is among the capabilities of the Common Room connector for Claude. Its Claude marketplace listing puts it this way: "Report on your team's activity and tie it to pipeline." Pipeline is the sales term for the deals a team has in progress. The two parts of that sentence correspond to the two things he needs: a report on the team's activity, and the link between that activity and pipeline. Once Common Room is added to Claude, he can ask for a report on his team's activity and ask for it to be tied to pipeline.